A new estimator receives a customer drawing and a request for a price. He wonders at what point he gets to check how the software has read the part. In the Claude for Manufacturing plugin, the `rfq-to-quote` skill builds an internal model of the customer's part from the drawing and drafts a geometry estimate from it. Gate 3 of Chain 1, the design gate at step 8, is where the estimator confirms it, and `approval-gates.md` places that confirmation before any hour is derived. His request also includes a part the shop has made before. A line with no model, such as a repeat part, does not skip the check: it passes the same gate on its operation list and tolerance reading.